TRY is Norway's largest communications group, according to Anthropic's customer case study "TRY accelerates creative excellence with Claude." It works in advertising and marketing and has 400+ creative professionals. The Anthropic product that TRY uses is Claude Enterprise. Anthropic files the company under the professional services industry and lists its location as Europe.